**I keep mixing up Apple's and Walmart's quarters. How does the earnings-reviewer plugin lay them out?**

The workflow of the plugin's earnings-analysis skill, in Anthropic's anthropics/financial-services repository, lists both companies among its common fiscal year patterns. Apple has a September fiscal year-end, with Q1=Oct-Dec, Q2=Jan-Mar, Q3=Apr-Jun and Q4=Jul-Sep. Walmart has a January fiscal year-end, with Q1=Feb-Apr, Q2=May-Jul, Q3=Aug-Oct and Q4=Nov-Jan. The same label covers different months at the two companies: by the workflow's calendars, Q1 runs October through December at Apple and February through April at Walmart. Neither matches a calendar-year company, whose Q1 is January through March.